Sticky notes for a repair are in no particular order at a marina-management company. Its Claude Enterprise MCP tunnel runs on Docker Compose across three machines, all with the wrong address, and the setup component issues the server certificate.

After editing the first host's `.env`, work in the deployment directory in this sequence:

1. On the first host, run `sudo rm data/tunnel-domain` to remove the stored domain.
2. Run setup immediately.
3. Apply the change on the first host.
4. On each host added from it, correct `.env` and, for a new ID, store a connect token.
5. Copy the new certificate to those hosts, which applies the change there.

Skip this sequence if only an added host is wrong. A wrong ID alone still takes all five steps. Research preview tunnels need release 3.0.0 or later.